**In the email-agent demo, what happens between the agent suggesting something and the job getting done?**

The email-agent demo in Anthropic's claude-agent-sdk-demos repository handles this with actions, which are specific, executable operations that a user triggers with one click in the chat interface. Its Actions Specification (v2) lays out five steps. First, the chat agent creates an action instance by filling a template with precise parameters. Second, the frontend renders the instances as buttons. Third, the user clicks one. Fourth, the backend executes the action by running the template's TypeScript handler. Fifth, the result is displayed in the chat. The handler runs at step four, so creating the instance only puts the offer on screen until the user clicks.